Production-like limits suit the last round of testing before a Claude API application goes live, and on Claude Platform they belong in a staging workspace. Earlier experimentation fits a development workspace with lower rate limits, and live traffic fits a production workspace with full rate limits and monitoring. Creating these three workspaces in one organization is known as environment separation.